**Do end customers apply for zero data retention through the enrollment link?**

*Anthropic told us our end customers apply for zero data retention from the Verification Portal link. Is that just another program handled like the rest?*

The entry point is the enrollment link, but the details differ. When Anthropic has told you that your end customers apply for zero data retention (ZDR) this way, they do so from the link you create for their Claude API user profile, the record that identifies their traffic. That route depends on Anthropic having said so for your platform.

ZDR comes with its own conditions and its own status field, so handle it as a separate flow. Before you give ZDR to an end customer who applied, check that their data retention exemption is `active`.